Jonas maintains an onboarding checklist for interns who build MCP servers in Python. One step says to press a button so that the server's tools show up in the browser tester. An intern reports that no such button exists, yet the tools are already on screen.

The checklist describes version 1 of the MCP Inspector, the browser-based debugging tool in the Python MCP SDK. In that version, a developer opened the Tools section and clicked "List Tools" to see what was available. Running `mcp dev mcp_server.py` now starts version 2, where the Tools tab lists the server's tools with no "List Tools" button at all. Jonas can drop the step: the intern connects by turning on the switch on the server's card, opens Tools and picks a tool. Version 2 needs Node.js 22.19 or later.